**Getting Claude to act on an attached file immediately**

To have Claude follow the instructions inside an attached text file without a check-in, state that in the message itself, for example "Follow the steps in this file." Attach the same file with no word about its purpose, and Claude will usually ask before acting on what the file says. This applies to Unified Claude (the combined tab for chats and tasks) in Claude Desktop 20.10192.0 or later on third-party platforms (3P).